`running`, `packages` and `last_results` hold the call state of Anthropic's Python loop for async tools on the Claude Messages API, where slow calls are answered as running and completed later. All three dicts use the `tool_use` id as key. `running` maps to the futures of calls whose final result isn't in `messages` yet. `packages` records what identifies each running call's work, for the result that is written if the call fails or is stopped. `last_results` mirrors the results in the last message while no response from Claude follows it.

```python
last_results: dict[str, ToolResultBlockParam] = {}
running: dict[str, futures.Future[str]] = {}
packages: dict[str, str] = {}
```